**Q: My understanding is that the live dashboards in Claude for Manufacturing stay private unless I share them myself. Is that correct?**

Yes. The plugin has two live dashboards, and it treats both as internal pages. Each is private until the user shares it, and no skill in the plugin does the sharing. Both hold information meant for the plant alone. The Operations dashboard carries priced downtime. The Quality Register carries customer names and the deadlines for notifying customers. Because sharing is left entirely to the user, check the audience before passing on either one.